**Halfway through `/demand-intake` we realized we'd rather just call the other side and negotiate. I assume that's a legitimate way to end the session and the intake wasn't wasted?**

Correct on both counts. The `demand-intake` skill in the litigation-legal plugin of Anthropic's claude-for-legal repository gathers context before a demand letter is drafted, and it does not decide whether the letter gets sent. The skill anticipates your situation directly, noting that some intake sessions end with "actually, don't send — let's negotiate directly." It calls that a valid outcome and says the intake record still has value.

That record is the saved `intake.md` file, which holds the parties, triggering event, legal or contractual basis, desired outcome and deadlines, plus any strategic answers you gave on leverage and downside tolerance.